**The Zoom plugin's Scribe batch example already has a webhook secret filled in. Can I leave it as it is?**

No, that value is a placeholder. In the batch submit example of the partner-built Zoom plugin for Claude (anthropics/knowledge-work-plugins), webhook notification is configured in the `notifications` object of the request body, which has two fields, `webhook_url` and `secret`:

```json
"notifications": {
  "webhook_url": "https://example.com/webhooks/scribe",
  "secret": "replace-me"
}
```

The secret is literally `"replace-me"`, and the URL on `example.com` is a stand-in too, so both need your own values. Waiting for this webhook is one of the two ways that the example gives to follow a Zoom Scribe batch job; the other is polling `/jobs`.